**My SDK is strongly typed, no dictionaries. How am I meant to construct per-tool settings for the Managed Agents built-in toolset?**

Build each entry from the member type for its tool. The SDKs model an entry of the `configs` array (`Configs` in C# and Go) in Claude Managed Agents (beta) as a union with one member per built-in tool, discriminated by `type`. Where an SDK takes typed values instead of plain dictionaries or hashes, that union is the array's element type. To configure `bash` and `grep`, you create one entry from the `bash` member and another from the `grep` member. The typing doesn't change the JSON an entry serializes to, so `{ "name": "bash", "enabled": true }` remains a valid shape.